Answering several multiple-choice questions from Claude with one reply became possible in Claude Desktop on 2026-06-23. The user selected an option, moved through the questions one at a time, and had all selections sent as one message. This was the inline card that v1.15200.0 added to Code. Removing an unwanted Cowork session from the sidebar, from recents, or from the Spaces views also dates from that version, which introduced session deletion in those views.